**Q: My understanding is that fallbacks in the Anthropic C# SDK only work when the API provider implements them on the server. So if a provider doesn't, I have to write the logic myself, right?**

No, the SDK has an option for that case. On 2026-06-09, version 0.7.0 of `Anthropic.Foundry`, the SDK's Foundry package, added a client-side fallbacks middleware, intended for API providers that do not support server-side fallbacks. The same release added support for server-side fallbacks on refusal, alongside the models `claude-mythos-5` and `claude-fable-5`. Version 0.7.0 therefore covered both situations: server-side fallbacks where a provider supports them, and client middleware where it does not.